**Q: What's the full list of things Claude can ask my desktop to do with `computer_toolset_20260801`?**

The computer use toolset on the Claude API contains 17 member tools, each one an action that your application runs. Grouped informally:

- **Seeing the screen:** `screenshot`, `zoom`
- **Clicking:** `left_click`, `right_click`, `middle_click`, `double_click`, `triple_click`
- **Dragging and pointer control:** `left_click_drag`, `mouse_move`, `left_mouse_down`, `left_mouse_up`, `cursor_position`
- **Scrolling:** `scroll`
- **Keyboard:** `type`, `key`, `hold_key`
- **Pausing:** `wait`

You don't declare them one by one. A single entry in the request's `tools` array provides all 17:

```json
{"type": "computer_toolset_20260801"}
```

Each call then arrives as a `tool_use` block whose `name` is one of these members and which carries `"toolset_name": "computer"`.